**Platform Zero Data Retention terms** is the heading in Anthropic's Verification Portal (https://portal.anthropic.com/programs/platform-terms) where a company looks for terms covering zero data retention (ZDR) on its end customers' traffic. Organizations on Claude Platform on AWS or Claude Models on Google Cloud (Anthropic managed) open the portal from the Claude Console. If no terms are shown, the company asks its account team whether it can offer ZDR, which terms apply, and how to accept them. Companies without an account team ask the Anthropic sales team.